At a museum, Hana's Ruby chatbot looks up catalog entries and pastes the matches into the prompt as one blob of text. She wants to hand Claude those hits in a dedicated form, return whole documents from her lookup tool, and experiment with a much larger context.

The Anthropic Ruby SDK (anthropic-sdk-ruby) added a feature for each wish during 2025. Support for search result content blocks, suited to her catalog hits, came in version 1.2.0 (2025-07-18) and again in version 1.5.0 (2025-08-08). The `context-1m-2025-08-07` beta was added in version 1.6.0 (2025-08-12), and it arrived as a beta feature. Documents in tool results came in version 1.9.0 (2025-09-10).

Version 1.9.0 is the first release that contains all three, so Hana should upgrade at least that far.